Queries leave a self-hosted Claude Managed Agents server as soon as agents search with the built-in web tools, even on a tightly configured server. The inference provider performs searches and fetches, and it does so outside the sandboxes, beyond the reach of their network rules. A short list of permitted sites doesn't change this: the search service receives each query no matter what `web_tools.allowed_domains` or `web_tools.blocked_domains` contains.